**Q: I'm writing the provisioning spec for the machine that will run our Claude Enterprise MCP tunnel stack. What goes in it?**

For the Docker Compose deployment, specify:

* A Linux host or VM
* Docker Compose 2.24 or later
* cosign 3 or later, for verifying the release signatures
* OpenSSL 3
* A user with access to Docker and `sudo`

On the network side, the firewall must allow DNS and outbound connections on TCP 443 to the hostnames that MCP tunnels require. Make sure bash or zsh is available, since the engineer runs the setup commands in one of those shells. If the target turns out to be Kubernetes, this spec doesn't apply, and you set up the tunnel with Helm instead.